On Tuesday afternoon, a freelance marketer named Kwame applied an edit to a client's ad campaign through Claude and the Toffu plugin. The next morning the client calls to say the edit was meant for a different campaign. Can he take it back?

He can, provided he acts soon enough. Toffu, a Claude marketplace plugin for working with ad accounts on Google, Meta, LinkedIn and other platforms, includes a tool named undo_change. Its listing says that undo_change reverts an applied change within 24 hours. An applied change is a stored proposal that has been run against the account, for example with apply_change. Wednesday morning falls less than 24 hours after Tuesday afternoon, so Kwame's edit is still inside the window. Had the client waited until Thursday, the 24 hours in which undo_change reverts a change would already have passed.